A dental office manager in Alabama opens the Medicaid provider manual page, meets a click-through screen, and asks the practice's IT contractor whether every chapter sits behind it. The contractor checks `STATES.md`, the state Medicaid policy scrape checklist in the fraud-detection skill of Anthropic's anthropics/healthcare repository.

According to the Alabama row, the index `.aspx` page has a CPT/CDT click-through, but the chapter PDFs return 200 when fetched directly with curl, the command-line download tool. The index is https://medicaid.alabama.gov/content/Gated/7.6.1G_Provider_Manuals.aspx.

Alabama Medicaid publishes the manual quarterly as per-chapter PDFs, and the checklist recorded the April 2026 edition. The row shows a PDF count of 16 and one gap: the manual has no ambulance/NET billing chapter, so Admin Code 560-X-18 was used in its place.